Retained Claude prompts and responses need a destination for each end customer that a platform onboards to Enterprise Frontier Safeguards (EFS) on Amazon Bedrock. The destination, an S3 bucket with a KMS key, is recorded on the customer's Bedrock project, never at account level. Should AWS answer with `ConflictException`, Anthropic's approval is still on its way there, so retry after a few minutes. The AWS CLI command that records it is `aws bedrock put-project-data-retention-storage`:

```bash
aws bedrock put-project-data-retention-storage \
  --project-identifier "$PROJECT_ID" \
  --model-provider anthropic \
  --storage-destination customer_managed \
  --storage-configuration "kmsKeyArn=arn:aws:kms:us-east-1:111122223333:key/1234abcd-12ab-34cd-56ef-1234567890ab,s3BucketArn=arn:aws:s3:::amzn-s3-demo-bucket,s3BucketOwner=111122223333" \
  --region us-east-1
```